How can a scientist get analysis help while keeping sensitive data unshared? How can an AI's answer be requested so that its code, assumptions and sources are visible for checking? And once an entire workflow has been delegated, how does one test whether the output is trustworthy? These three abilities are what learners are meant to gain from the Claude Academy course AI Fluency for Scientists, which is in beta.